**I'm new to administering our Claude Enterprise plan. Just one team should lose access to the Claude Mobile apps. How do I set that up?**

Use a custom role, a method that is available only on Enterprise plans:

1. Go to Organization settings > Roles, and create or open a custom role.
2. On the Restrictions tab, select a mobile app restriction option.
3. Click "Save."
4. Assign the role to a group, and add the team's members to it.
5. On the Members page, set each person's role to Custom. They then have only the access that their custom roles give.

Check one thing before saving. A new role starts with all the capabilities, connectors, and models that your organization allows, and access adds up across custom roles. Turn off anything these people shouldn't have.